# How to turn off MCP tool search in Claude Code

Tool search is the default mechanism by which Claude Code defers MCP (Model Context Protocol) tool definitions and loads them on demand. Three settings can switch it off, and each has its own caveats.

## Option 1: set `ENABLE_TOOL_SEARCH` to `false`

```bash
ENABLE_TOOL_SEARCH=false claude
```

All MCP tools then load upfront, with no deferral. The value can also go in the `env` field of settings.json instead of the command line. Setting the variable to `true`, or not setting it, defers tools, apart from the cases that always load upfront: models earlier than Claude Opus 4 and Sonnet 4, Google Cloud Agent Platform models earlier than Opus 4.5, Sonnet 4.5 and Haiku 4.5, and Microsoft Foundry deployments hosted on Azure.

## Option 2: remove the `ToolSearch` tool

```json
{
  "permissions": {
    "deny": ["ToolSearch"]
  }
}
```

Omitting `ToolSearch` from `--tools` has the same effect. MCP tools load upfront, but a placeholder `defer_loading` entry can still appear in a request, and a gateway might reject it.

## Option 3: rely on `CLAUDE_CODE_DISABLE_EXPERIMENTAL_BETAS`

Anywhere other than the desktop app's Code tab, this variable holds tool search off, and your own `ENABLE_TOOL_SEARCH` setting can't bring it back. Two exceptions apply:

1. An organization running Claude Code v2.1.227 or later can use managed settings to keep tool search on despite the variable, depending on how you sign in and connect.
2. In the desktop app's Code tab, tool search can stay on when you set the variable yourself and are signed in to the app with a Claude account. Add `ENABLE_TOOL_SEARCH` with the value `false` to turn it off there.